**PHP SDK 1.10 on Windows. Credential error right after a successful `ant auth login`. Fix?**

Point the SDK at the folder where `ant` saved the login. On Windows, Anthropic's PHP SDK before 1.11.0 reads a different config folder from the `ant` CLI, so it can miss the profile and fail with a 401 or a credential error from the Claude API.

Run `ant auth status`, find the `Config dir` value, and set the environment variable `ANTHROPIC_CONFIG_DIR` to that path for the process that runs your PHP code.

The same fix applies on Linux and macOS when `XDG_CONFIG_HOME` is set. There `ant` uses `$XDG_CONFIG_HOME/anthropic`, while the Python, Java, Ruby and PHP SDKs read `~/.config/anthropic/`.